Tomás maintains tooling for a game studio. He has been tacking house conventions onto every message he sends in Claude Code, when what he really wants is to adjust the standing instructions, the opening context, and the wording of one skill.

A Claude Code mod reaches those through separate events. A mod registers hooks, JavaScript handlers that Claude Code runs when a named event happens, with `on(eventName, handler)`. The `prompt.submit` event covers the submitted prompt, and three others cover the rest of what Claude reads:

- `prompt.section` is for each section of the system prompt.
- `prompt.context` is for the context sent with the first message.
- `skill.prompt` is for a skill's text.

So Tomás handles `prompt.section` to change the standing instructions, `prompt.context` to change what accompanies the first message, and `skill.prompt` to reword the skill.